History-editing enforcement applies to every account on Claude Opus 5.6, Claude Sonnet 5.6, Claude Fable 5.2 and Claude Mythos 5.2. It is separate from the thinking block-binding controls (`thinking.block_binding` and `input_transformations`), which are a beta that requires `thinking-binding-controls-2026-08-01`. Wherever that beta header is rejected, an application uses strip-and-retry in place of the controls.